Suppose only pages 1-5 of a PDF are wanted as text, or the extracted text should keep the document's layout. The options `-f 1 -l 5` take care of the page range and `-layout` preserves the layout. With neither option, the command simply extracts the text. All three forms belong to pdftotext, the poppler-utils program documented in Anthropic's pdf skill (anthropics/skills on GitHub).

```bash
pdftotext -f 1 -l 5 input.pdf output.txt
pdftotext -layout input.pdf output.txt
pdftotext input.pdf output.txt
```